Creating the GitHub App that links Claude Code to a GitHub Enterprise Server instance can take a single click, because a manifest for the app is generated in advance and the browser is sent to the instance to confirm it. This path is the guided setup, available on Team and Enterprise plans. When an environment doesn't allow the redirect, the Owner uses the manual setup instead.